`max_uses` caps how many searches the Claude Messages API web search tool may run in one turn, and failed searches are counted along with successful ones. What happens past the cap depends on where the call came from. An extra direct call yields a `web_search_tool_result` that is an error with the code `max_uses_exceeded`. An extra call made from code execution, as in dynamic filtering, makes the code execution run end with an error.

```json
{"type": "web_search_20250305", "name": "web_search", "max_uses": 5}
```